"View design systems" is an item in the Claude Design menu on the Artifacts page in Claude (called Library for some accounts). It shows all design systems, including those moved from standalone Claude Design. Clicking a name opens that design system, and Owners can open a design system's menu and choose "Set as default" to make it the organization's default. Moved design systems also appear in the design system menu when making designs and slide decks.